Ingrid is a blind software developer who listens to Claude's answers in VS Code with VoiceOver. She remembers the end of an answer being talked over by an announcement that it was her turn, so she missed Claude's closing lines. She also heard the status of an agent repeated.

Claude Code 2.1.336 improved screen reader support in the VS Code extension on both points. The announcement "Ready for your input." no longer cuts off Claude's last reply in VoiceOver, so it does not interrupt the reply Ingrid is listening to. Separately, the extension's new look stops saying an agent's state twice.

The two improvements have different conditions. The first names VoiceOver as the screen reader. The second applies to the new look of the extension. Ingrid gets both with VoiceOver and the new look on version 2.1.336.